Consider a job that calls the Claude API with no one looking at the output while it is generated. Nobody there experiences the wait, so a change that chiefly improves how long a response feels offers little, and total time is what remains to shorten. For that reason, streaming is not raised as a latency option for such a caller.